**Q: I've written JSON test scenarios for my Claude Agent Skill. Which built-in command do I use to run them? I can't find it anywhere.**

You can't find it because it doesn't exist: there is currently no built-in way to run Agent Skill evaluations. You can create your own evaluation system to run your scenarios and check the results against the behavior you expect.

The missing runner doesn't make evaluations optional extras. They are your source of truth for measuring a Skill's effectiveness. To judge whether the Skill is working, run your evaluations and compare the results with a baseline, meaning Claude's measured performance without the Skill.